An overloaded error or internal server error may start reaching application code after a developer adds a fallback from Claude fast mode (`speed: "fast"`) to standard speed. The cause is the setting that makes the fast request fail quickly: with `max_retries` at `0`, the Anthropic SDK stops retrying those transient errors too. Resending becomes the application's job, which a bounded Python loop can handle:

```python
client = anthropic.Anthropic()


def resend_on_server_error(**params):
    for attempt in range(3):
        try:
            return client.with_options(max_retries=0).messages.create(**params)
        except anthropic.APIStatusError as error:
            if error.status_code < 500 or attempt == 2:
                raise
```